**An open server that still asks people to sign in**

Jonas runs a small MCP server holding his university department's style glossary, and it needs no login. He lists it under "Managed MCP servers" in the Enterprise Admin Console with "OAuth" set to "None" and "Headers" empty, yet staff using Claude in Word must select "Connect".

The Claude for Microsoft 365 add-in connects a usable server in one of two ways. With "None" and at least one entry under "Headers", it sends those headers and connects with no sign-in. With "Auto-register (dynamic client registration)", or "None" with no "Headers", each member selects "Connect" in the "Connectors" menu and signs in with OAuth, and the authorization server must support dynamic client registration.

Jonas's empty "Headers" put him on the OAuth path. A server that needs no sign-in still needs one entry, so he adds one such as `X-Tenant-ID`.